**How Claude's choice of a tool reaches the MCP server**

In an application built on the Model Context Protocol (MCP), Claude's decision to call a tool passes through two components before it arrives at the MCP server. Your server is the first: it spots the decision in Claude's response and hands the tool and Claude's arguments to the MCP client. The MCP client is the second, sending the MCP server a `CallToolRequest`. The response from Claude that starts this chain is called a tool use request.